HIPAA eligibility covers Claude's thinking feature on `/v1/messages`, the Messages API endpoint, when it is used with `thinking`. One part is carved out. Thinking titles, a beta option for showing a short status line while Claude thinks, aren't HIPAA eligible. A HIPAA-enabled organization can therefore have Claude reason before it answers, but a request of theirs that sends the titles beta header, `thinking-display-titles-2026-12-01`, returns a 400 error.